**Hard-coded `000000` text and where footers go**

Prompt text and arrays of text runs in a `pptxgenjs` deck come out hard-coded as `000000` when a placeholder has no `color`. The pptx skill in `anthropics/skills` therefore requires a `color` even on chart, image and table placeholders, in addition to the text placeholders that also hold position, size and weight. It likewise keeps footers, logos and `slideNumber` off individual slides. All of these live on layouts, one for each frame (title, section divider, title only, chart + commentary, table), and each layout is made with `defineSlideMaster()`.